Gathering registration details, a public finance figure and cloud account IDs from other teams can easily outlast a one-hour window. That matters for companies applying to Anthropic, at a software vendor's request, for zero data retention or the beta Enterprise Frontier Safeguards program on Claude requests sent through the vendor's product. The link that the vendor supplies to open the Verification Portal is good for roughly an hour, so the practical order is to prepare first and then ask the vendor for a fresh one.